**Q: Claude Code plugin is in a marketplace I haven't added. One command, or add the marketplace first?**

One command can start both steps. Claude Code 2.1.275 (September 17, 2026) added a `--marketplace` option to the `/plugin install` command:

```
/plugin install <plugin> --marketplace <source>
```

Replace `<plugin>` with the plugin that you want and `<source>` with the source of the marketplace that offers it. Claude Code offers to add that marketplace before it installs the plugin, so adding it does not have to be a separate step beforehand. Run `claude --version` if you need to check that your installation is 2.1.275 or later.